Ordering custom eyeglasses means filling in separate values for each eye, optional lens coatings and measurements in a strict format. An optician's developer, using Claude Opus 5.6 on the Claude API, has been pasting sample orders into the system prompt so that the ordering tool gets called properly.

Those samples have a dedicated home. A tool definition accepts an optional field, `input_examples`, which holds concrete examples of valid inputs and shows Claude how to use the tool more effectively. It is most useful for complex tools like this one, with nested objects, optional parameters or format-sensitive inputs.

The developer moves each sample order into `input_examples` as an object that is valid against the tool's `input_schema`, the JSON Schema for its parameters. The written `description` still matters most, so it stays detailed, and the examples are added on top of it.